While setting up browser tests for a remote Model Context Protocol (MCP) server, Sergio needs a custom return path for sign-in. His candidates, borrowed from an older project, are `/api/auth/done` and `/done.html`.

Neither is allowed in the MCP Inspector's web client. The custom OAuth callback path, set under **Client Settings → OAuth Redirect → Callback path** and saved as `oauthCallbackPath` in `client.json`, must be a plain path starting with `/` that meets four conditions:

- it is not `/` itself
- it does not end in a file name with an extension
- it does not start with `/api`
- it is not `/healthz`

`/api/auth/done` breaks the third rule and `/done.html` breaks the second. A path such as `/callback` satisfies all of them, and the web client then sends and listens on `<origin><path>`, which Sergio's registration must list exactly.